**The `agents/tools/` subdirectory**

`agents/tools/` is a suitable home for tool files in an `ant apply` project (`ant` CLI 1.30.0 or later). Each YAML or JSON file holds one tool or a list of tools, for example `get_ci_status.json`:

```json
{
  "type": "custom",
  "name": "get_ci_status",
  "description": "Get the CI status of a pull request",
  "input_schema": {
    "type": "object",
    "properties": {
      "pull_request": {
        "type": "integer",
        "description": "Pull request number"
      }
    },
    "required": ["pull_request"]
  }
}
```

A Claude API agent file in `agents/` includes it by listing `./tools/*.json` under `tools`. The subdirectory matters because `ant apply` refuses to insert a file it would also read as an agent.